**Archive or delete requests don't confirm secret removal**

A request to archive or delete a vault or credential on a self-hosted Claude Managed Agents server succeeds even if the deletion in your secret manager fails. The secret can therefore remain after a successful response. To catch this, search the server's log for a failed removal that carries the credential's ID, then delete the matching secret from the secret manager yourself.